Rosa runs the front desk at a veterinary clinic and pays for a Claude subscription for her own use. A coworker mentions that Claude can now look at bank accounts, and Rosa wants to know whether that is a real feature, how new it is, and whether it is meant for someone like her.

The feature is Personal Finance in Claude, which Anthropic announced as available in beta on November 5, 2026. It lets a person connect bank and card accounts and ask about their money in their own words. The account type listed for it is Individual, which matches Rosa's personal subscription. The announcement described it as read-only and named the Pro, Max, and Ultra plans in the US, so Rosa should also check that her plan is one of those three.